Before any tickets can be pulled, an agent watching for launches has to know where the tracker is, which calibration table of risk patterns to apply and which channel handles escalation. In Anthropic's claude-for-legal Product Counsel Plugin, those details are kept in `~/.claude/plugins/config/claude-for-legal/product-legal/CLAUDE.md`. Reading that file is step one for the launch-watcher agent; step two is a tracker query limited to tickets with a target date no more than 30 days away.